**A same-namespace server drops out after a policy edit**

A software vendor uses an MCP tunnel for Claude Enterprise, installed with Helm, and restricts where the tunnel's pods may connect. After a developer adds one remote documentation server to the allowed list, an MCP server in the release's own namespace becomes unreachable.

The cause is in the chart's egress policy. A default rule allows pods in the release's namespace, and the first entry in `networkPolicy.egress.mcpServers` ends that rule. The list must therefore name your MCP servers, including those in the release's namespace. An entry uses labels with a namespace, or a CIDR range:

```yaml
networkPolicy:
  egress:
    enabled: true
    mcpServers:
      - {labels: {app: docs-mcp}, namespace: docs, port: 8080}
      - {cidr: 10.0.12.7/32, port: 9000}
```

The developer adds an entry for the missing server. Teams that don't use the chart's egress policy leave `networkPolicy` out of `values.yaml`.